An IT administrator at a publishing house, Tom, tried to take a retired newsletter bot out of his organization's default workspace. The request came back with status 200, yet the bot is still a member there, and he suspects a bug.

This is the defined behavior of the Claude API's Delete Service Account Workspace Member endpoint, `DELETE /v1/organizations/workspaces/{workspace_id}/service_accounts/{service_account_id}`. When the request targets a service account's implicit membership in the default workspace, it returns 200 but is a no-op: nothing changes and the membership persists.

Tom should therefore not read a 200 from this endpoint as proof that the service account lost access to the default workspace. The response names the IDs given in his request even when nothing was removed. The call needs an `org:admin` OAuth access token; Admin API keys are not accepted.